**`--format` as an override of `ant`'s two defaults**

`--format` replaces whichever default output the `ant` CLI for the Claude API would otherwise choose. One default covers commands that create or modify resources: `auto`, which prints indented JSON. The other covers list and retrieve commands and depends on the destination. A terminal gets the interactive explorer, a text interface for browsing responses, and a pipe gets indented JSON. This retrieve command overrides its default and asks for YAML:

```bash
ant models retrieve --model-id claude-opus-5-6 --format yaml
```